Breaking changes in a minor release are possible before version 1.0, so Rust developers should take care when upgrading the library they use for the Claude API. In exchange they get OpenTelemetry tracing, pagination, retries, structured outputs, streaming, and typed requests and responses. Adding it from crates.io takes one command:

```bash
cargo add anthropic
```

That library is the Claude Rust SDK, released as a public beta on December 16, 2026.